**Two requests landed on my desk for our Claude Enterprise org: "only let people use approved models" and "show us what the design team did in Claude last quarter." Same tool for both?**

No, these go to two different features. The first request is prevention, which is the job of Inference hooks: Anthropic sends each governed request to your AI security server (an HTTPS service that you or your security vendor operates), and a request that the server denies never reaches the model. A model allowlist is one of the rules such a server can enforce.

The second request is audit, which belongs to the Compliance API. You use it to retrieve records of what already occurred. Sort future tickets the same way: stopping something beforehand means Inference hooks, and reviewing it afterward means the Compliance API.